**Q: I run evals for an ML team. How does Intercom test a model before putting it behind Fin?**

Intercom compares everything against what is already running in production. Pedro Tabacof, Staff Machine Learning Scientist at Intercom, called the process "exhaustive" in Anthropic's case study on the company, and said, "Every change, from minor tweaks to major updates, is rigorously tested against our production baseline." The case study lists four things the evaluation examines: answer accuracy, resolution rates, customer satisfaction and response quality. It treats one requirement as the most important: each model must prove it can deliver consistent, high-quality responses at scale. Fin is Intercom's AI support agent, which the company powers with Claude.